The `/math-proof:siege` Escalation rule, part of the math-proof plugin for Claude Code, bars the judge from spending a query on asking a worker to recall or reconstruct a proof from the literature, whether of the [GOAL] claim or of anything else. The skill gives its reason: the workers have no library to consult, and such a task gives them nothing to reason with. Invoking known theorems inside an attack is treated as a different matter and is allowed.